**Q: Our MCP server's `resources/read` output depends on who is signed in, and traffic passes through a multi-tenant gateway. How do we keep one person's cached result from reaching another?**

Return `cacheScope: "private"`. In the Model Context Protocol proposal SEP-2549 (created 2026-04-09, status Final), that value of the `cacheScope` field marks a response as containing user-specific data. Only the requesting user's client MAY cache it, and shared caches such as multi-tenant API gateways MUST NOT serve it to a different user.

It is the appropriate choice for `resources/read` results that depend on the authenticated user, and also for filtered list results that vary per user. SEP-2549 describes the design as accepted; the current MCP specification and its changelog are authoritative.